**I run development for a small nonprofit and a colleague mentioned something called Instrumentl that works with Claude. What is it supposed to do?**

Instrumentl is an integration for nonprofits, listed in the Claude marketplace at claude.com/marketplace/plugins/instrumentl. Its tagline there reads "Find, evaluate, and manage your grants." The listing presents the integration as a way to make Instrumentl a native part of your AI workflow, and it describes the result as "an intelligent partner that helps you find, win, and manage grants faster, directly in Claude." That description is the listing's own claim about the product. The page carries an "Add to Claude" link, which opens in a new tab.